**Q: Where's the setting for how users get added to our Claude org?**

Look for the **User provisioning** section. In Claude it sits under **Organization settings > Organization and access** (claude.ai/admin-settings/organization). In Claude Console it is in the **Identity and access** settings (platform.claude.com/settings/identity).

It offers three modes. **Invite only**, the default, means people are added and removed by hand. **Just-in-time (JIT)** creates an account when someone assigned to your Anthropic app in your Identity Provider (IdP) first logs in. **SCIM directory sync** adds and removes members as IdP assignments change, and it isn't available for Team plans or for Console organizations joined to a Team plan's parent organization. If you pick JIT or SCIM, confirm that all users are assigned to the Anthropic app in your IdP before clicking "Save changes," because unassigned users will be deprovisioned.